Moving a workload from `api.anthropic.com` to Google Cloud does not have to change the retention policy that applies to it. One Google Cloud offering has Anthropic as its data processor and follows the first-party Claude API's policy. An organization there can ask for zero data retention (Legacy ZDR), which is granted by request, or use HIPAA readiness once it meets the requirements documented for that platform. That offering is Claude Models on Google Cloud (Anthropic managed). The Google managed variant differs, since the cloud provider processes its data.